For a Claude telemetry destination, the **OTLP endpoint URL** field takes a base address only. Enter the HTTPS URL of your observability platform's OTLP/HTTP endpoint using a hostname; an IP address isn't allowed. A path prefix is fine, as in `https://gateway.example.com/otlp`. Leave off `/v1/traces`, since the Claude API appends that suffix itself. When the destination also has a **Traces endpoint URL**, the API uses that URL instead.